**Keeping an audit trail of your own**

An organization that wants its own audit trail for Claude Desktop on third-party (3P) can have the app send telemetry to a collector that the organization owns. Nothing travels over this connection until an administrator sets it up, and its destination is the organization's collector instead of Anthropic. The feature that provides it is the app's OpenTelemetry export.